**Is Helius something I can add to Claude, or is it only a separate service? I thought I saw it listed as a plugin.**

You saw it correctly. Helius has a listing in the Claude plugin marketplace, at claude.com/marketplace/plugins/helius. The plugin is meant for building on Solana, a blockchain, with Helius, and its one-line description begins with the words "Build on Solana with Helius". The listing page also carries an install option and a link to the plugin's source. If your project targets the Solana blockchain and you want to work with Helius from Claude, that marketplace entry is the one to look up.